On a six-person design team, only Mei knows how to link frames into something clickable, so every concept test waits in her queue. Her manager wants the other designers to produce prototypes of the same quality on their own.

Mei has already customized `/design-handoff`, the Design plugin skill in Claude Cowork that turns a flow description and a component library into a wired, clickable HTML build. Her version carries the team's component map, its data fixtures and the wrapper page their prototypes sit in. She can share that customized skill with her teammates. Any designer on the team can then go from spec to clickable build the same way, and concept testing stops waiting on someone who wires frames by hand.